On call overnight, Diego finds that every job relying on one outside identity provider has stopped getting access to the company's Anthropic organization at the same moment. He wants to know whether someone retired that provider's registration.

The attribute to check is `archived_at` on the `anthropic_federation_issuer` data source, which belongs to the public-beta Anthropic Terraform provider and describes a registered external OIDC identity provider. If `archived_at` is set, all rules referencing that federation issuer reject token exchange. An archived issuer therefore affects every rule that points to it, which would fit a failure across many jobs at once.

```hcl
data "anthropic_federation_issuer" "jobs" {
  federation_issuer_id = var.federation_issuer_id
}

output "archived_at" {
  value = data.anthropic_federation_issuer.jobs.archived_at
}
```

If a value appears, `archived_by_actor_id` shows Diego which actor archived the issuer.